**Am I right that the adversity planning guidance in Anthropic's Bio-Research plugin treats a crisis as something you both can't avoid and can benefit from?**

Yes. The plugin's Adversity Response Planning skill describes adversity as inevitable and opportune at the same time. It says "inevitable" because almost every project goes through an existential crisis or a sharp turn. It says "opportune" because two valuable outcomes are possible. One is that the researcher fixes the problem and upgrades the project in the same move. The other is that the researcher develops the skill of reasoning a way out, which the skill ranks as the best growth opportunity.